**Q: Brand new to Claude Managed Agents here. I'd like my agent to already know our formatting preference on its very first run. Can I put that into its memory myself?**

Yes. A memory store, the beta Managed Agents feature that carries information between sessions, can be written to directly through the API, including before any session has run. Send `POST /v1/memory_stores/{memory_store_id}/memories` with two values: a `path` saying where the memory lives in the store, and the `content` to save there. In the Python SDK:

```python
mem = client.beta.memory_stores.memories.create(
    store.id,
    path="/preferences/formatting.md",
    content="Always use tabs, not spaces.",
)
```

Here `store.id` identifies your existing store. Keep the returned `mem` object, since `mem.id` is what you pass when you later read, update or delete this memory.